**Telling Claude to answer for you and stop scheduled posts**

Two closing sentences get Claude to field questions in your Slack channel during a break and to hold its scheduled posts until you return:

```text
While I'm out, when anyone asks here, answer from this message and the channel's history. Pause this channel's scheduled posts until I say I'm back.
```

They go at the end of a message that begins with `@Claude`, says who is covering, and gives the status of each piece of work. Together these parts form a time-away prompt for Claude Tag, posted and pinned in the personal channel you share with Claude.